A solar installer's internal assistant has tools named in mixed case by different teams. The developer is about to lowercase the whole catalog, and he also wonders why Claude's lookups contain dots, asterisks and vertical bars.

His app uses the regex variant of the tool search tool, `tool_search_tool_regex_20251119`, on the Claude API with `claude-opus-5-6`. In this variant Claude writes Python `re.search()` patterns instead of sentences, up to 200 characters long. Matching is case-insensitive, so the lowercasing job is unnecessary.

Three common patterns show the style. The plain `"weather"` matches tool names and descriptions that contain that word. `"get_.*_data"` allows anything in the middle, which catches both `get_user_data` and `get_weather_data`. `"database.*query|query.*database"` matches the two words whichever comes first. Natural language queries belong to the other variant, `tool_search_tool_bm25_20251119`.